Before moving a greenhouse-monitoring agent to infrastructure as code, its developer collects the special opt-in headers that his hand-written HTTP calls used to send. He wonders where to paste them all.

In the Anthropic Terraform provider, he may not have to paste any. Each resource type with `beta_` in its name, such as `anthropic_beta_agent` or `anthropic_beta_environment` for Claude Managed Agents, calls a beta API. When every call to that API needs a particular beta header, the provider sends the header itself.

His job is limited to the extras. If he uses one argument that needs its own beta header, he lists that header in the resource type's `betas` argument. This works only where the type has a `betas` argument, so he checks the type's reference page on the Terraform Registry, which covers each resource's arguments and attributes.